**How to turn on balance rollup for one wallet in TRES**

Balance rollup is balance-diff-based activity tracking for chosen assets. These steps follow the tres-settings-management skill in the TRES Finance plugin for Claude Code and use the TRES MCP GraphQL API.

**1. Turn the address into an internal account ID.** Platform settings mutations identify a wallet by `internalAccountId`, so look the address up first:

```graphql
query {
  internalAccount(identifier: "0x1887fa9edadeab7562b01cc3f4fa246ace2c3cdd") {
    results {
      id
      name
      identifier
      parentPlatform
    }
  }
}
```

The returned `id` is the value to use. The `parentPlatform` field names the top-level chain family: `ethereum` covers Ethereum, Arbitrum, Polygon and others, and one address in that family can hold separate settings for each L2.

**2. Read what is stored.** In the `platformSettings` query, `platform` together with `internalAccountId` returns just the per-wallet override. Passing `internalAccountId` by itself lists every platform for that wallet, `platform` by itself gives the platform-wide settings plus all its per-wallet overrides, and no arguments return everything stored.

**3. Write the change after the user approves it.**

```graphql
mutation {
  setPlatformSettings(
    platform: ARBITRUM
    internalAccountId: 714128
    balanceRollupSettings: {
      assetIdentifiers: ["native"]
      interval: DAILY
    }
  ) {
    settingsId
    platformSettings {
      balanceRollupSettings { assetIdentifiers interval }
    }
  }
}
```

Here `"native"` means the chain's native asset; tokens are listed by contract address instead. The `platform` argument is mandatory. Dropping `internalAccountId` would apply the setting across the whole platform. Because the mutation is a patch, existing values it does not mention are kept, and `introspect("setPlatformSettings")` reveals the remaining arguments.